**Q: How is time to first chunk measured when streaming from Claude's OpenAI-compatible endpoint, and what part of the reply does the trace record?**

On the `anthropic.chat.completions.create` OpenTelemetry span, which the Claude API emits for `POST /v1/chat/completions`, the attribute `gen_ai.response.time_to_first_chunk` is a `double`. It gives the seconds to the first chunk that has content or a tool use, and only a streaming response's span has it. That differs from `anthropic.messages.create`, where it measures to the stream's first `content_block_delta` event.

The reply is in `gen_ai.output.messages`, a content attribute. It works as on `anthropic.messages.create`, where it is a JSON string with the response as one `assistant` message, but it holds only the text and the tool uses that the OpenAI-compatible endpoint returns.